Whether a project's frontend is written in React, Vue, plain HTML or another stack, and whether it is styled with Tailwind or CSS, a coding agent can implement a finished design directly in that codebase. This route from design to code is offered for designs made in Subframe, the visual design plugin listed in the Claude marketplace.